**All routes went dark after adding a few (Claude Enterprise MCP tunnel)**

*We had 98 routes, added two MCP servers plus a route for their OAuth authorization server, and now even the old servers are unreachable. I expected only the overflow to fail.*

Your tunnel now has 101 routes. The maximum on a Claude Enterprise MCP tunnel is 100, and every route counts, including one for an OAuth authorization server.

The limit doesn't trim the extras. Above 100, the tunnel stack's client can't connect at all, which means that none of its routes work, the original 98 included. Bring the total down to 100 or fewer, and include authorization server routes in the tally whenever you plan an addition.